**What's the Google Cloud URL for Get Review Case?**

*Our setup is Google Cloud (Anthropic managed). I know the path `/v1/compliance/review/cases/{case_id}`, but what host and auth do I pair it with?*

For Google Cloud (Anthropic managed), the beta Get Review Case call goes to `claude.googleapis.com`, with your project in the URL and the compliance path appended after `claudeOrganization/invoke`:

```bash
curl https://claude.googleapis.com/v1/projects/$ANTHROPIC_GOOGLE_CLOUD_PROJECT/locations/global/claudeOrganization/invoke/v1/compliance/review/cases/$CASE_ID \
    -H 'anthropic-version: 2026-10-21' \
    -H "Authorization: Bearer $(gcloud auth application-default print-access-token)"
```

The bearer token comes from running `gcloud auth application-default print-access-token`, and the location segment is `global`. Set `CASE_ID` to the case's `rvc_...` ID. The request reads one compliance review case, meaning a record of an organization's messages that Anthropic flagged and sent to the organization to review.